**A sister team with its own Claude organization wants to take over Code Review for one of our repositories. How do I release it? I've heard removal is sometimes blocked.**

To release it, remove it from your list. In **Organization settings > Claude Ship** on claude.ai, click **Edit** on the repository's row, then click **Remove repository** at the bottom of the dialog. After that, another Claude organization can set the repository up in Claude Code Review.

Removal is blocked in one case: while the repository's GitHub organization is covered as a whole, meaning **Review runs** is set on the organization's row. In that situation you can't remove the repository, and the option you have is turning off its **Code review** switch.